**Does read-only mode treat removal from claude.ai and removal from Slack the same way in Claude Tag?**

No, and the gap matters for both channels and workspaces.

Refused while the mode is on:
- Removing a channel from Claude Tag, unless the channel has a setting that stops the API from removing it
- Disconnecting a workspace or Enterprise Grid in claude.ai

Still allowed in Slack:
- Deleting a channel, which also removes it from Claude Tag
- Uninstalling Claude's Slack app, which can disconnect a workspace and delete the workspace's data

The uninstall is the one to watch because of the possible data deletion. These rules apply to the Claude Tag API's read-only mode (beta, Claude Enterprise organizations only).